One way to build a system that converts questions into SQL is to start simple and add a technique at a time:

1. A test SQLite database
2. A basic prompt
3. Examples added to improve the prompt
4. Chain-of-thought prompting
5. Retrieval Augmented Generation (RAG) for complex schemas
6. Query self-improvement
7. Evaluations

This is the order followed in "Text to SQL with Claude", the Claude Cookbook guide dated September 23, 2024, whose Python code uses the model `claude-sonnet-5-5`.